**What to attach to the browser session on click**

A click on the Linked billing link button calls for two freshly created values, saved on your back end and associated with both the browser session and the customer's record. One of them has a specific job: being random and secret, it shows that the approval was begun by your back end. That one is the PKCE code verifier, and its companion is the `state` value. Linked billing is a beta feature of Claude Platform OAuth.